`cmek_preserve` is the Access Transparency event for CMEK content preservation on Claude Platform. Its preservation reason codes include `policy_violation_investigation` and `csae_report`. The event is written regardless of what started the preservation: a human reviewer and an automated safety pipeline both lead to a preservation event being recorded.